A reporter at a regional paper is working on a story about summer heat in different neighborhoods. He has his own interview locations but no background data on district lines, who lives where, or climate, and he asks whether Claude can draw on ready-made material.

With the Felt Maps plugin from the Claude marketplace, there is a place to look. Its listing says the Felt MCP server, which connects Claude to the Felt GIS platform, lets Claude tap into Felt's curated library of public datasets. The library covers four subjects: boundaries, demographics, infrastructure and climate. For the heat story, boundaries relate to district lines, demographics to the residents, and climate to the weather angle. The listing names these categories only, so the reporter would need to check which datasets exist for his region.